**Questions and Answers: Future Research Consent in the clinical-trial-protocol Skill**

These answers reflect what the clinical-trial-protocol skill in Anthropic's anthropics/healthcare repository tells Claude to put in a preliminary device or drug trial protocol, mainly in Section 10.4, "Future Use of Stored Specimens and Data".

**Must a participant agree to future research in order to enroll?**
No. That consent is optional and voluntary. A person can say yes to the study and no to future use without any impact on study participation.

**Where is the choice recorded?**
It appears either as a separate part of the informed consent form (ICF) or on a separate consent form.

**Who is responsible for informed consent?**
Section 10.5 lists it among the duties of the Principal Investigator, together with participant safety, submissions to the institutional review board (IRB), and compliance with 21 CFR 50, 56, 312/812 and ICH-GCP.

**What kinds of samples are covered, and what might be done with them?**
Biospecimens include blood, tissue and other samples. The future research is unspecified at the time of consent, and genetic/genomic research and biomarker discovery are named as possibilities.

**Are the samples labeled with identities?**
They are coded or deidentified, and contact information is kept separately from them.

**Can outside researchers receive them?**
Yes. Sharing may extend to both academic and commercial researchers.

**Does a participant gain financially from commercial use?**
The draft discloses the potential for commercial use and states that the participant receives no financial benefit.

**Will participants learn what later studies find?**
Results are not returned, with one exception: findings that are clinically actionable, when the IRB has approved their return.

**Is the decision reversible?**
Consent for future use can be withdrawn at any time, and specimens are destroyed on request. Data already generated from them may be retained.